Finding Sumo Logic alerts by their status, their severity or their monitor name is something Claude can do on a natural-language request. A search uses the tool `alerts___alertsSearch`, and a single alert is retrieved by ID with `alerts___alertsReadById`. Together the pair makes up the Alerts capability of the Sumo Logic plugin in the Claude marketplace.